A freelance bookkeeper named Tomás has recurring jobs in Cowork, in Claude Desktop, and his account has begun moving them off his laptop. He opens the lid on a train with no signal, the move fails, and nothing more happens for hours, even after he is back online.

Claude Desktop v1.52386.3 (2026-09-11) changed this behavior, so Tomás needs that version or a later one. The change concerned the automatic move of Cowork scheduled tasks to the cloud, and it applied only to accounts where that move had started. Earlier versions tried at once when the computer woke, then waited hours after a failed try. With the change, the app waited about a minute after the computer woke, and while offline it checked again each minute.